Claude Haiku 5.5, Claude Sonnet 5.5 and Claude Opus 5.5 are each described in a system card of their own, a document with detailed documentation of that model:

- Claude Haiku 5.5 System Card: https://www.anthropic.com/document/claude-haiku-5-5-system-card
- Claude Sonnet 5.5 System Card: https://www.anthropic.com/document/claude-sonnet-5-5-system-card
- Claude Opus 5.5 System Card: https://www.anthropic.com/claude-opus-5-5-system-card

The Haiku and Sonnet addresses contain `/document/`, while the Opus address does not.